# Plan review: a draft pilot of unified Claude

A Claude Enterprise admin submitted this plan for unified Claude, the experience that merges chat and Cowork. The security review is still running, and the security team has accepted the risk of a small pilot.

> 1. Turn on Chat and Cowork unified in Organization settings > Capabilities.
> 2. Sort out roles afterward.
> 3. Drop pilot members freely if they lose interest.
> 4. Open it to everyone when the pilot feels good, and announce it that morning.

**Lines 1 and 2 are reversed.** First move everyone outside the pilot to a custom role that preserves their current access without Chat and Cowork unified, leaving Owners and Admins out of that move. Then give Chat and Cowork unified to the pilot role. The organization setting goes on last.

**Line 3 hides a cost.** A member removed from the pilot keeps moved chats only as read-only.

**Line 4 uses the wrong trigger.** The remaining roles receive Chat and Cowork unified once the security review clears, and the announcement goes out a few days earlier.

**Communication is missing.** Ahead of both launches, the announcement should state the start date and where questions go. It should link the employee pages What's changing for you, the Quick-start and the FAQ. Each team needs one named person collecting feedback. Starter prompts built on the company's own connectors and files speed adoption.

**Support is missing.** The helpdesk needs the IT cheat sheet before the pilot starts. For an employee who can't see the new experience, the sequence is to refresh the Claude app, then verify the setting for both the organization and that person's role.